**Q: Can I completely silence Claude Desktop's deprecated-configuration notice for my users?**

Only partly. Claude Desktop v1.40609.0 (2026-08-27) added an in-app warning for organization configurations that use a deprecated field. Each user was to see a dismissible notice from September 10, 2026, and once more in the 24 hours before the field stopped being accepted. The `disableConfigDeprecationWarnings` key, new in that release, hides the first showing only, and the final 24-hour reminder still appears.

The notice's Details dialog names each field, its replacement, the cut-off date and what changes then. Its Copy report button puts a plain-text summary for administrators on the clipboard. Besides third-party (3P) deployments, the warning appears on standard deployments whose device-management profile uses one of these fields.